Writing to a CRM (customer relationship management system), as opposed to only reading from it, calls for tools that add or alter records. A new activity, deal, note, organisation or person corresponds to `addActivity`, `addDeal`, `addNote`, `addOrganization` or `addPerson`. Modifying an activity corresponds to `updateActivity`, and converting a lead into a deal to `convertLeadToDeal`. All seven names appear in the tool list of the Pipedrive connector for Claude.